**The web search tool schema in Python**

The schema for Claude's web search tool is an object with three fields: `type`, `name` and `max_uses`. In Python, for the Claude API, it looks like this:

```python
web_search_schema = {
    "type": "web_search_20250305",
    "name": "web_search",
    "max_uses": 5
}
```

Here `type` is `web_search_20250305`, `name` is `web_search`, and `max_uses` caps the number of searches Claude can perform, at 5 in this example. The schema works only after the organization has enabled the Web Search tool in the settings console.